**Q: A colleague told me JAKALA cut about 70% of its senior staff after bringing in Claude. Is that what happened?**

No, the 70% figure concerns time, not headcount. According to Anthropic's case study on JAKALA, a data and AI company based in Milan, about 70% of senior team time was redirected from data assembly, reporting, and other systematic work toward higher-judgment client work. Overall team productivity rose by about 30%, and senior strategists were spending most of their time on strategic and advisory work.

The case study also reports faster agent delivery. JAKALA's first production agent took about a quarter to reach a live client deployment, while later agents shipped into client environments in weeks.